**Field dictionary: nulls, zeros and unfamiliar values in Linked billing**

These entries cover data returned to an app that uses Linked billing in Claude Platform OAuth, a Beta Service whose behavior can change. Each customer has a user profile, and a connection ties the customer's Claude organization to that profile.

**`connection_status`.** A `null` here means the link state is unknown. The same holds when its `type` is one your code doesn't recognize. Neither case is evidence that the customer is linked or unlinked.

**`last_revoked_reason.type`.** Handle any value your code has never seen as `other`.

**`user_profile_id`, in Usage and Cost Analytics API rows grouped by profile.** A null value collects two kinds of usage. One is usage that named no profile. The other is usage metered outside requests, with code execution container time as an example.

**`amount`, on that API's cost endpoint.** For a request your organization pays for, this is its cost, measured the same way as **Your spend** in the Claude Console. For a request the customer pays for, it is 0.

**`list_amount`, on the cost endpoint.** This holds the request's list price no matter who pays.

**Payer.** No such field exists, and no filter selects by it. You infer the payer from the two cost fields together. A row with `amount` at 0 and `list_amount` above 0 usually means the customer paid for all of that row's usage. The word "usually" is part of the rule, so a report should present the result as an inference.